A data manager at a water district hesitates to let an AI model touch years of pipe records. His worry is that something could be overwritten or removed without his knowledge. GIS Cloud's listing in the Claude marketplace describes how its MCP server handles this. According to the listing, it works through a propose-confirm model: a change is proposed, and the user approves every write. Destructive actions are clearly flagged. This matters because the server includes tools such as `delete_layer` and `delete_table` alongside the ones that create data. The listing also says that access uses account-scoped OAuth, meaning authorization tied to the user's account. By the listing's description, if the manager asks Claude to edit or delete pipe features, the write waits for his approval, and a destructive action is marked as one.